Porting a concert ticketing bot from Python to TypeScript, a developer finds that the reply has no content to display. The port awaits the setup line and not the line that sends the fan's question.

With the Anthropic SDK helper for message threads (a Messages API beta that holds a conversation on the server), TypeScript needs it the other way round. Building the helper takes no `await`, while each turn does:

```typescript
const thread = client.beta.messages.thread({ model: "claude-opus-5-6", max_tokens: 16000 });
const reply = await thread.send({ role: "user", content: "Are balcony seats left?" });
```

What `send` returns is an ordinary message, read through its content blocks. The Python version loops over them and prints the text ones:

```python
reply = thread.send({"role": "user", "content": "Are balcony seats left?"})
for block in reply.content:
    if block.type == "text":
        print(block.text)
```

The helper requires `@anthropic-ai/sdk` 1.2.0 or `anthropic` 2.2.0, or later.